**Does `token_lifetime_seconds: 600` shorten my Entra tokens?**

*My Anthropic federation rule for an AKS workload has 600 there, yet the decoded Entra token still lasts over an hour. Is the setting being ignored?*

It's working, but it applies to a different token. On a federation rule, `token_lifetime_seconds` sets the lifetime of the Anthropic access token that `POST /v1/oauth/token` returns, the `sk-ant-oat01-...` token used to call the Claude API. It doesn't describe the Entra token. With Entra Workload Identity on AKS, that one defaults to 60 to 90 minutes, and the issuer's `max_jwt_lifetime_seconds` is the field that limits how long a lifetime Anthropic accepts. A 600-second access token needs no renewal code from you, because the Anthropic SDK refreshes it automatically.